**Connecting Claude to STAAD.Pro**

Someone who wants Claude to work with Bentley STAAD.Pro can find a plugin for that purpose in the Claude marketplace and add it to Claude from there. The plugin is a Model Context Protocol (MCP) server, and its route into STAAD.Pro is the OpenSTAAD API. Its maker is Bentley Systems Inc., and it is named the OpenSTAAD MCP Server.